**Giving Claude Code something to follow for a particular task**

A person using Claude Code can author their own material for it to follow whenever a task comes up that needs it. What they write is called a skill. Claude Code follows the skill at the point when a task calls for it. Anyone wanting to learn how to write one can turn to Claude Academy's Build with Claude collection.